A financial advisor with access to the CAIS platform may need to weigh one alternative investment product on that platform against another. Plain-language information, taken from materials made available by asset managers, is the basis on which one tool in the Claude marketplace supports that task. That tool is CAISey, whose listing states that it helps advisors who are CAIS platform users evaluate and compare such products quickly.